A solo developer is exploring looks for a language-learning app's home screen. The current routine is a script that sends a prompt to the Claude API, saves the returned HTML, and opens it in a browser. Each small visual change means editing the prompt and running the script again, even though nothing at this stage needs to be automated.

Claude Design suits this kind of work. It is meant for frontend design done outside the API, and it provides a canvas and design tools where Claude generates designs and iterates on them interactively. The developer can drop the script and refine the screen there, starting from the guide at https://support.claude.com/en/articles/14604416-get-started-with-claude-design.

If the app later generates interfaces through API calls, Anthropic's sample `<frontend_aesthetics>` system prompt snippet is the way to encourage better frontend design in those requests.